**Q: I assumed `getAllUsers()` in the Zoom Video SDK for Linux gives me everyone except my own bot. Is that so?**

It isn't: `getAllUsers()` includes self. For a list without your own user, call `getRemoteUsers()`, which returns remote users only. The Zoom plugin's video-sdk skill in Anthropic's knowledge-work-plugins repository shows three user methods on `IZoomVideoSDKSession`, the session object you get from `getSessionInfo()`. The third, `getMyself()`, returns the current user as a single `IZoomVideoSDKUser*`, while the two list methods each return an `IVideoSDKVector<IZoomVideoSDKUser*>*`.

```cpp
IZoomVideoSDKSession* session = video_sdk_obj->getSessionInfo();

IZoomVideoSDKUser* myself = session->getMyself();
IVideoSDKVector<IZoomVideoSDKUser*>* all = session->getAllUsers();
IVideoSDKVector<IZoomVideoSDKUser*>* remote = session->getRemoteUsers();
```